A business analyst pastes two thousand record IDs into a CRM query, which grows to about 40,000 characters. She has read that queries may be much longer than that, so she wonders whether she can send it in the web address as usual.

She cannot, because two separate Salesforce limits apply. A query in SOQL, the Salesforce query language, may be at most 100,000 characters long. The request URI plus headers, however, is limited to 16,384 bytes, and the encoded `q` parameter of `GET /query` counts toward that figure.

For very long SOQL, the salesforce-api skill reference in anthropics/claude-tag-plugins advises a Bulk API 2.0 query job, which takes the SOQL in the POST body:

```
POST /services/data/v66.0/jobs/query
{"operation": "query", "query": "SELECT ..."}
```

The job is asynchronous. She polls `GET /jobs/query/{jobId}` and downloads CSV from `GET /jobs/query/{jobId}/results`.